The operations lead at a regional news publisher oversees several internal tools built by different teams. He heard in passing that one of Anthropic's models is being withdrawn, and he wonders how his organization would be told if its tools are among those concerned.

Email is the channel. In its September 30, 2026 deprecation notice for Claude Sonnet 4.5, Anthropic stated that "anyone affected hears from us by email." The retirement in question is that of Claude Sonnet 4.5 (`claude-sonnet-4-5-20250929`) on the Claude API, set for November 30, 2026. He can therefore ask his teams whether such a message from Anthropic has arrived. The same notice explained what affected users have to do: applications still calling Claude Sonnet 4.5 need to change before the retirement date to keep working, and Anthropic recommended Claude Sonnet 5.5 as the model to move to.